**Ranking backup models by preference**

The preferred backup belongs at the front. With `[{"model": "claude-opus-5"}, {"model": "claude-opus-4-8"}]` attached to a `claude-opus-5-5` request that gets refused, the Claude Messages API runs `claude-opus-5` and then `claude-opus-4-8`. An answer from `claude-opus-5` ends the sequence, so `claude-opus-4-8` never runs in that case. If one backup needs different settings, a different `max_tokens` for instance, its entry can override them for that attempt. The array is the value of `fallbacks`, the field behind the server-side fallback beta (`server-side-fallback-2026-07-01`).